The "This is a beta tunnel" steps archive a leaked research preview MCP tunnel in claude.ai, but the response may need more. Follow the first of these cases that applies, if any:

- **A private key, cluster, or host could be exposed:** carry out the compromised MCP tunnel response, which also covers an Owner's account that could be exposed.
- **An Owner's account could be exposed:** secure the account and check each tunnel.